With the Spend Limits API, a Claude Enterprise organization can tie a member's spend cap to the life of an incident. The cap goes up as the incident starts, giving the responder room to work, and it is rolled back after the incident closes. The raise should not be open to anyone at any time: gate it on the incident management system. One way is to require a live incident ID and confirm that the member is assigned to that incident. The API is limited to Claude Enterprise and requires an Enterprise Admin API key.